**How does media reach my code with Zoom's RTMSManager? What do the handlers receive?**

RTMSManager, the option recommended by the Zoom plugin for Claude in its Realtime Media Streams (RTMS) quickstart, delivers media as events that you subscribe to with `RTMSManager.on(...)`. The payload comes in two shapes. The `'audio'` and `'sharescreen'` events pass `{ buffer, userName }`, while the `'transcript'` and `'chat'` events pass `{ text, userName }`.

```javascript
RTMSManager.on('audio', ({ buffer, userName }) => {
  console.log(`Audio from ${userName}: ${buffer.length} bytes`);
});

RTMSManager.on('transcript', ({ text, userName }) => {
  console.log(`${userName}: ${text}`);
});

RTMSManager.on('chat', ({ text, userName }) => {
  console.log(`[Chat] ${userName}: ${text}`);
});

RTMSManager.on('sharescreen', ({ buffer, userName }) => {
  console.log(`Screen share from ${userName}`);
});
```